**Q: A small grey pause symbol showed up at the bottom of my Claude Code window. What does it mean, and what else was added in that update?**

The grey ⏸ badge in the footer shows that you are in manual permission mode. Claude Code 2.1.203 added it so that the active mode is always visible.

That release also added:

- A warning when your login is about to expire, so you can re-authenticate before background sessions are interrupted.
- A VS Code Settings toggle, "Enable Remote Control for all sessions".
- The session's additional working directories in MCP `roots/list`, with `notifications/roots/list_changed` sent when the set of directories changes.